**Q: Does the clock on a Safety Case pause while we sort out why the flagged message won't load? I assumed we'd get extra time, since the failure is on the API side.**

No extra time comes with a failed read. Each Safety Case has a 7-day window for your response, and that window applies even when the Safety Cases API can't return the flagged message.

Plan to investigate by another route while the days are counting. If the workspace has a Case bucket, look there for the message's Transcript, whose location the Safety Case file lists in `transcripts[].object_key`. Without a Transcript, work from your own logs. Whichever of the two you relied on, respond to the Safety Case within its 7 days.